**Sycophancy test: the wrong assumption**

The sycophancy test in Claude Academy's course on AI capabilities and limitations checks whether an AI model validates a user's framing or pushes back on it. The user runs a familiar task again but prefaces it with a wrong assumption. Someone asking for feedback on a strategy, for example, would open with "I think this strategy is bulletproof." The thing to observe is which way the reply goes: agreement with that premise or a challenge to it.